**Q: If our Opportunity object has no created-date field, the Common Room roi-attribution skill can still check whether a deal was "sourced" in time, can't it?**

No. Without a created-date field, "sourced" timing can't be checked, and the skill tells Claude to say so.

The skill discovers fields by listing `CustomField` objects filtered by `entityType`, first for the Opportunity and then for the Account. On the Opportunity it looks for stage, amount, type, created date and close date. On the Account it looks for the domain/website field. Field ids then go in `properties` as `cf_…`, and the values come back under `customFields.cf_…`.